**`VERTEX_REGION_CLAUDE_5_5_SONNET` in Claude Code**

`VERTEX_REGION_CLAUDE_5_5_SONNET` is the region variable that Claude Code 2.1.332 began reading for `sonnet` requests and background requests on Google Cloud's Agent Platform (Vertex). The change matters to setups configured for the earlier model: when only the `4_5` variable is set, those requests go to `CLOUD_ML_REGION` or to `us-east5`.